**Building an inventory of which CAs our Claude Enterprise MCP tunnel uses before we revoke one. Only the running installs count, I assume?**

Stopped installs count too. Print the certificate authority (CA) fingerprint of every install of the tunnel, including stopped ones and any that share a cluster or host with another install.

Point the command at each install separately. On Helm, use that install's own name and cluster context. On Docker Compose, use its own deployment directory. An added Docker Compose host uses the CA of its first host.

Missing an install matters, because requests fail immediately on any install whose CA gets revoked. On research preview tunnels, this procedure requires release 3.0.0 or later.